The GitHub repository `anthropics/claude-tag-wif-gateway-sample`, titled "Claude Tag Custom Gateway — Sample Implementation", is a reference implementation of the gateway connection that the Claude Tag documentation describes under Federated cloud access, on the page "Connect a gateway". Its README labels it sample code: it is not maintained, it does not accept contributions, and it is not a supported product. The code is meant to be read, adapted and reviewed against your own security requirements before any production use.